Before routing a request in Claude Platform Linked billing (beta), check who pays and which endpoint it targets. Send it as your operator service account if you pay for it, if it uses billable code execution (which can't bill a customer), or if the endpoint isn't a supported one. What remains can use the customer's OAuth access token, which works only on `/v1/messages`, `/v1/chat/completions`, `/v1/messages/count_tokens` and the Models endpoints.